The two values copied from the Claude Console end up in different containers when following the quickstart for MCP tunnels (Claude Platform, research preview). The domain is written into the proxy's config file next to its listening address:

```yaml
listen_addr: ":8080"
tunnel_domain: ${TUNNEL_DOMAIN}
```

The token is passed through the environment as `TUNNEL_TOKEN` to the service that runs `tunnel --no-autoupdate run --url http://localhost:8080` with `network_mode: "service:mcp-proxy"`. That service, aimed at the proxy's port 8080, is `cloudflared`.